**My JWT verifier is pinned to RS256 like all our other login providers. Will that work for Claude ID tokens, and where are the keys?**

Only if you switched your app to RS256. Otherwise, Sign in with Claude (currently a beta) uses ES256 for your app's ID tokens, so pin the verifier to that. Whichever applies, allow exactly one algorithm, the one that your app uses. The discovery document lists signing algorithms, but you shouldn't accept them all.

For the keys, read the `jwks_uri` value in the discovery document; Anthropic's public keys are at that address. Those keys and the single permitted algorithm are the two inputs that your JWT library needs to verify the signature.